**Letting the support agent highlight form fields**

To let a support agent point out fields while helping someone through a form, the annotation option for the agent has to be switched on. The Zoom plugin's Form Completion Assistant quick start, in Anthropic's knowledge-work-plugins repository, enables annotation for the agent and leaves it disabled for the customer. Both choices go in the settings object for the Zoom Cobrowse SDK, under these two names:

```javascript
allowAgentAnnotation: true,     // Agent can highlight fields
allowCustomerAnnotation: false,
```